Dynamic workflow review in Claude Managed Agents (beta) pays off in three situations beyond tuning a finished run. The first is the initial run after the agent's system prompt has been changed. The second is a phase that is open while no thread gets created. The third is results that differ from one run to the next. Anyone assisting with the session should offer the review unprompted in these cases, keeping in mind that the agent must print the workflow in a paid turn once no run is open.